Players of a murder-mystery game can open a "detective's notebook" that shows Claude working through clues before it names a suspect. The developer's event log contains two delta types that the handler does not recognize, and one session lost its connection halfway through the deductions.

Those events belong to Claude's thinking output, the reasoning carried in `thinking` content blocks. In a Messages API stream, thinking uses two delta types: `thinking_delta` and `signature_delta`. The handler needs to expect both, alongside the `text_delta` events that carry ordinary text.

For the broken session, the half-finished deductions cannot be continued. A thinking block cut off by an interruption is not partially recoverable, and the same holds for tool use blocks. Streaming can resume from the most recent text block, so the game should not feed notebook fragments back as a resume point.